**Oldest user profiles first on the Claude API. How?**

Pass `order=asc` to `GET /v1/user_profiles`. The `order` query parameter sets the sort direction and applies to whichever field `order_by` selects. It takes two values:

- `desc`, the default: newest first when sorting by `created_at`, or names in descending order when sorting by `name`.
- `asc`: oldest first when sorting by `created_at`, or names in ascending order when sorting by `name`.

Because `order_by` already defaults to `created_at`, the direction is the only thing you need to change to see the oldest profiles at the top:

```bash
curl "https://api.anthropic.com/v1/user_profiles?order=asc" \
    -H 'anthropic-version: 2026-10-21' \
    -H "Authorization: Bearer $ANTHROPIC_API_KEY"
```